**I was about to define my own dataclasses for each browser action's arguments. Does the Anthropic SDK already ship those?**

It does. In the browser toolset (beta in the Python and TypeScript SDKs), each member of your driver, meaning each action method, receives two things: the call context and the member's input as a typed object. For `navigate`, that type is `BetaBrowserNavigateInput`. The import location depends on the language.

Python:

```python
from anthropic.types.beta import BetaBrowserNavigateInput
```

TypeScript:

```typescript
import type { BetaBrowserNavigateInput } from "@anthropic-ai/sdk/resources/beta";
```

The input types for the other members come from the same two modules, so you don't need to write your own.